**Running an entire Desktop session as a subagent**

To have one subagent's system prompt and tool restrictions govern a full session in Claude Desktop's Code tab, start a new local session, enter `@`, and pick the subagent from the choices. The subagent has to be a user-level one. Desktop's model picker still determines which model the session uses. This procedure is what Desktop offers in place of the `--agent` flag of the Claude Code CLI.